**Requests rejected right after a major SDK upgrade**

*Moved to the newest major SDK version for Claude Models on Google Cloud (Anthropic managed). A few calls that used to work now get rejected. Did I break my Google setup? Should I stay on the old release?*

Check the API version before your Google setup. The newest major versions of the SDKs send API version `2026-10-21`, and that version rejects some requests that older code sends. Failures that start with the upgrade and hit only certain calls fit that explanation.

The latest release of each SDK is still the one to use with Claude Models on Google Cloud (Anthropic managed), so update the rejected requests for `2026-10-21` instead of settling on the old release. Keep in mind, too, that these Google Cloud clients are in beta.